Pulling packages from PyPI while building the ops container of Anthropic's openshell-policy quickstart is allowed by setting `PUBLIC_INDEX=1`, while a package mirror is named through `PIP_CONF`. The packages themselves are hash-locked. The ops container is the companion to the NVIDIA OpenShell gateway when that gateway runs in Docker, and commands are run inside it with `scripts/ops`. The target that these two variables apply to is this one:

```sh
make ops-image
```